`cache_control` added by a proxy is one of the network causes of failed model calls in self-hosted Claude Managed Agents. It concerns deployments that upgrade from 0.16.0 or earlier and send traffic to their inference provider through a proxy that inserts `cache_control` into each call. Model calls from the new release can fail in that setup. The remedy is on the proxy: turn off the behavior.